**`target`, `workspace_id`, `oauth_scope` and `token_lifetime_seconds` on a federation rule**

`target` names the identity that a Claude Admin API federation rule maps to, given as a type of `"service_account"` plus a `service_account_id`. The other three arguments set the resulting access: its workspace, its OAuth scope and its lifetime in seconds. Token exchange succeeds only when the targeted service account belongs to the rule's workspace. Creating the rule in the Python SDK takes an `org:admin` OAuth token.

```python
client.beta.organization.federation.rules.create(
    name="gha-deploy",
    issuer_id=issuer.id,
    match={"audience": "https://api.anthropic.com",
           "claims": {"repository_id": "<repo-id>", "repository_owner_id": "<owner-id>",
                      "ref": "refs/heads/main", "event_name": "push"}},
    target={"type": "service_account", "service_account_id": sa.id},
    workspace_id="wrkspc_...",
    oauth_scope="workspace:developer",
    token_lifetime_seconds=600,
)
```